**Q: I'm mapping our farm's daily paperwork to the AGRI connector's tools. Which ones create operational records?**

For operational records in AGRI, the cloud farm-management platform, the agri-mcp.tcit.cl connector's Claude marketplace listing includes these ten create tools:

- `agri_create_application_orders`
- `agri_create_budgets`
- `agri_create_goods_issues`
- `agri_create_goods_receipts`
- `agri_create_harvest_tags`
- `agri_create_invoices`
- `agri_create_machine_tasks`
- `agri_create_purchase_orders`
- `agri_create_tasks`
- `agri_create_watering_control`

Each name starts with `agri_create_` and ends with the kind of record it makes: application orders, budgets, goods issues, goods receipts, harvest tags, invoices, machine tasks, purchase orders, tasks and watering control. Machine tasks have a tool of their own, apart from `agri_create_tasks`. The connector requires an AGRI account.